**Noise and ties at low rep counts**

Rep count is the number of repeated runs behind a score in a `/claude-api hillclimb` eval loop for a Claude-powered app. When it is low, a round with train down and test up is classed as noise. Train is the split of cases read while iterating, and test is the split that measures the result. The change is kept only if a second run shows the pattern again. A separate rule settles ties: when rounds come out even, the later round is preferred.